**Identity providers with WAG: beta, details on request**

An identity provider can be used to control which agents get access through workload authorization grants (WAG), the Claude Managed Agents feature for calling MCP servers under an agent's own identity. This use is in beta, as is WAG itself. To obtain integration details, mention your provider when you request WAG access for your organization.